Priya runs the Kubernetes cluster behind a food-delivery dispatch system, and its nodes have little internet access. She is preparing to install the components that let Claude call dispatch tools, and she wants to check the downloaded software first.

For the MCP tunnel stack in Claude Enterprise, installing and verifying have their own outbound needs, all on TCP 443:

| Who connects | Destination | When |
| --- | --- | --- |
| Helm, cluster nodes, Docker | `us-docker.pkg.dev` or your own registry mirror | Install and upgrade |
| cosign, the verification tool | `us-docker.pkg.dev` and `tuf-repo-cdn.sigstore.dev` | Verification before an install or upgrade |

If her company has a registry mirror, Helm and the nodes can use it in place of `us-docker.pkg.dev`. The machine where she runs cosign needs both of its listed hostnames. The same access is needed again at each upgrade.